`input_transformations` is the response field in which the Claude API lists thinking blocks that it dropped under `drop_block` mode on models with preserved thinking, such as Claude Haiku 5.5. Its entries repeat. Once an edit to earlier history invalidates a block, that block fails again on every later request that replays it, and each failure adds another entry. Summing entries per request therefore overstates the number of breaks. The correct unit is new dropped blocks per conversation, with each block counted only the first time it appears.